**List Organization Rate Limits**

List Organization Rate Limits is an endpoint in the Claude API beta reference. It lists the Messages API rate limits for the organization, using a `GET` request on a path with no path parameters:

```
GET /v1/organizations/rate_limits
```

It is separate from List Workspace Rate Limits, which lists the limits of a single workspace at `GET /v1/organizations/workspaces/{workspace_id}/rate_limits`.